`$client->files->upload(file: 'upload_me.txt')` does not open a file named `upload_me.txt`. In the Anthropic PHP SDK (0.43.0 or later, no beta header), a plain string given to `file:` becomes the contents of the file stored in the Claude Files API, so this call stores the characters of the filename. To send what is actually on disk, open the path yourself and wrap the handle with `FileParam::fromResource()`.

```php
use Anthropic\Core\FileParam;

// Uploads the file's real contents, not its name
$file = $client->files->upload(
    file: FileParam::fromResource(fopen('upload_me.txt', 'r'), contentType: 'text/plain'),
);
```